Rotating the key that signs agent tokens on a self-hosted Claude Managed Agents server involves adding extra public keys to the published key set. Those keys are PEM files, and their paths go in `agent_identity.published_key_files`, or `CMA_AGENT_IDENTITY__PUBLISHED_KEY_FILES` in the environment. Two limits apply. Your web host serves the new keys only once `export-issuer` has been given the list and its files have been republished, and a listed key is merely published, which doesn't make it the server's signing key.